`anthropic.FileDownloadParams{}` accompanies the file ID in `client.Files.Download`, the Anthropic Go SDK call that retrieves a file from a Claude Managed Agents session (beta). The method lives on `client.Files`, although the session-scoped listing lives on `client.Beta.Files`. The caller reads `resp.Body` with `io.ReadAll` and closes it. A file whose `Downloadable` field is false has to be skipped, because the download fails with a 400.

```go
// inside a loop over client.Beta.Files.ListAutoPaging results
f := files.Current()
if !f.Downloadable {
    continue
}
resp, err := client.Files.Download(ctx, f.ID, anthropic.FileDownloadParams{})
if err != nil {
    panic(err)
}
data, err := io.ReadAll(resp.Body)
resp.Body.Close()
if err != nil {
    panic(err)
}
fmt.Println(f.ID, len(data))
```